A developer at a furniture retailer wants her support bot to carry return instructions only when a shopper brings up sending something back. She looks for a worked example of such instructions kept in a file of their own.

Anthropic's GitHub repository anthropics/single-agent-loop-kit has one: the `returns` skill at `examples/support-desk/single_loop/skills/returns/SKILL.md`. It belongs to `single_loop/`, the version of the support desk example for the made-up company Tamberwick Home in which the agent runs as a single loop. The skill covers the return policy and how to start a return, and its header says when to load it:

```
---
name: returns
description: Return policy and how to start a return. Load when a customer wants to return or send back an item, or asks whether they can.
---
```

The description names two triggers she can adapt: a customer who wants to return or send back an item, and one asking whether they can.